Anthropic's single-agent-loop-kit skill handles eval gaps in two stages. For each chain of agents with no task, each break with no task, or a task that does not grade the end, Claude writes a task (or has `/claude-api build-eval` extend the set) and lists it in `PLAN.md`, without adding it yet. The proposed tasks go to the check-in. Once the person agrees, they are run on the unchanged system so they have a baseline row before anything changes.